**Q: The MCP server we connect to Claude has a huge catalog. Is there a way to hold back tool descriptions at the start instead of sending them all?**

Yes: the boolean `defer_loading`. When it is `true` for a tool in the beta MCP connector, that tool's description is not sent to the model initially. It defaults to `false`, so you have to opt in. To defer a whole server's tools, set it in the toolset's `default_config`:

```json
{
  "type": "mcp_toolset",
  "mcp_server_name": "example-mcp",
  "default_config": {"defer_loading": true}
}
```

The option is meant to be used with the tool search tool, which searches across large tool sets. An entry in `configs` can set it for one tool instead.